**A subagent's `MEMORY.md` in Claude Code**

`.claude/agent-memory/<agent-name>/MEMORY.md` is an index of the notes that a Claude Code subagent has saved. The subagent creates and updates the file itself, in the same format as the main auto memory index. When the subagent runs, the first 200 lines of the file, capped at 25KB, are loaded into its system prompt.